**Do I have to create a second set of logins for developers who'll use Claude Code with Claude for Government? I'd really rather not manage two account lists.**

You don't need separate logins. The Claude Code command-line tool, in early access in Claude for Government, signs people in to the same accounts as the Claude for Government portal.

Those accounts have to exist before rollout, and each user must meet two conditions. First, a routing rule has to cover the user. Second, the user needs a seat tier in which at least one model is enabled. Verify both for every developer who will use Claude Code, along with the organization-wide **Claude Code** switch under Product availability on the **Config** page, which is off by default.